Every checkout on Dmitri's laptop sits in a folder called `app`, so the folder name tells him nothing about which client's project is open. He has been pulling apart remote URLs with a fragile regular expression.

Claude Code already does that parsing for its status line, the bottom bar that shows your script's output. The JSON on stdin has `workspace.repo.host`, `workspace.repo.owner` and `workspace.repo.name`, taken from the `origin` remote, for example `"github.com"`, `"anthropics"` and `"claude-code"`. They are absent outside a git repository and when no `origin` remote is configured. For a gitlab.com project nested in subgroups, `owner` is the full namespace path with slashes, such as `"group/subgroup"`, so Dmitri should not treat it as a single word.

```bash
#!/bin/bash
jq -r 'if .workspace.repo
       then "\(.workspace.repo.host)/\(.workspace.repo.owner)/\(.workspace.repo.name)"
       else "no origin" end'
```